Before committing any developer time, a project manager at a web agency needs to know what a readiness review for AI agents will hand back, so that he can divide the work among his team.

If the review comes from WebMCP Evaluator, a Claude marketplace plugin that examines one public HTTPS page, the build plan arrives in three parts. The first, registered tools, covers the WebMCP tools the page already registers. The second, recommended tools, lists the tools to add. The third is a do-not-expose list, naming actions that agents must not be given. He can therefore split the plan three ways: one person cleans up the tools that exist, another builds the new ones, and everyone checks their work against the list of actions to withhold.